A Monday with no report makes an owner think the plugin has failed and stop looking for it, whereas a report missing one figure, with a note, still helps. On that reasoning, a scheduled run in Anthropic's Small Business plugin goes out whether or not every connector is healthy: `report-builder` shows "n/a" for the metric it could not pull and identifies which source was down. The rule is Step 5 of the `report-pack` skill.